**Missing documents that do not stop a medical necessity assessment**

Not every missing document blocks a prior authorization review. If the gaps are non-critical, medical necessity can still be assessed, and the Prior Authorization Review skill in anthropics/healthcare directs Claude to say so. Alongside that note, the user should see each gap itemized, with how critical it is and the specific request for the missing material. These reporting instructions belong to the Documentation Gap Check, the sixth step of the skill's Intake & Assessment subskill, and apply only when gaps are found.